**Q: I like to understand things before using them. What actually happens under the hood when a Claude conversation is compacted?**

The basic mechanism has three steps: render the conversation to text, ask the model to summarize it, and replace the old messages with that summary. The Claude Cookbook (March 20, 2026) illustrates this with a Python function of roughly 25 lines, which has this signature:

```python
def demo_compact(client, messages: list[dict], model: str) -> list[dict]:
    """Summarize the conversation and return a fresh message list containing only the summary."""
```

Its return value is a new message list that holds nothing but the summary. Treat `demo_compact` as a minimal illustration. Anthropic's first-party API has the robust, tested version, with automatic triggering at a token threshold, a typed content block and correct tool-use pairing.